**Q: So I read the plan Claude wrote before generating a test case and I'd like to tweak it. How do I make the next run follow my edited version? Do I need to put it in an assistant message?**

The Claude Cookbook's synthetic test data notebook puts it in the user turn. Pass your edited plan as the `custom_planning` argument of the Python helper `get_test_data`, which appends it to the prepared prompt:

```python
if custom_planning:
    synth_eval_prompt_ready += (
        "\n\nUse exactly this plan instead of writing your own <planning>:\n"
        + custom_planning
        + "\n\nThen output the <variables> block."
    )
```

The helper does not add tags around your text. It expects `custom_planning` to already include its own `<planning></planning>` tags, so keep them in the string you pass. The `<variables>` block is the generated test case.